**Identifying the session, organization and user behind a Cowork event**

An administrator on a Team or Enterprise plan who reads Cowork's OpenTelemetry export often needs to know where an event came from. The unique identifier of the session is in `session.id`, the organization's UUID is in `organization.id`, and the user's account UUID is in `user.account_uuid`. Alongside them come `user.account_id`, `user.id`, `user.email`, `workspace.host_paths` and `terminal.type`. Together these fields are called the standard attributes. Only first-party deployments send the account-related ones, namely `user.email`, `user.account_id`, `user.account_uuid` and `organization.id`.